Step 2 of the use-case-triage skill, in the privacy-legal plugin of Anthropic's claude-for-legal repository, checks house triggers: the team's own criteria for when a privacy impact assessment (PIA) is needed. Claude reads them from the trigger criteria under `## PIA house style` in this file:

```
~/.claude/plugins/config/claude-for-legal/privacy-legal/CLAUDE.md
```

A met trigger makes the classification at minimum PIA REQUIRED. An unmet trigger sends Claude on to Step 3, the mandatory assessment check, before it may conclude PROCEED.